**Troubleshooting: `resources/templates/list` results in an MCP client**

These entries apply to a Model Context Protocol (MCP) client that implements protocol version 2026-07-28 and calls `resources/templates/list` to learn which resource templates a server has.

**Symptom: the client shows fewer templates than expected.** Look for `nextCursor` in the result. When this optional string is present, further results may be available beyond the ones returned. It is an opaque token marking the pagination position after the last returned result, so it should not be parsed as a page number or an offset.

**Symptom: the client cannot find `resourceTemplates` at the top level of the message.** A successful reply is a `ListResourceTemplatesResultResponse`, whose top-level fields are `jsonrpc` (always `"2.0"`), `id` and `result`. The templates are one level down, because `result` holds the `ListResourceTemplatesResult`.

**Symptom: validation rejects a result from a 2026-07-28 server.** Compare the validator with the type. `ListResourceTemplatesResult` requires `resultType`, `ttlMs`, `cacheScope` and `resourceTemplates`, the last being an array of `ResourceTemplate`. It treats `nextCursor` and `_meta` as optional and permits additional keys. A validator that demands `nextCursor` or forbids unknown keys is too strict.

**Symptom: parsing fails because `resultType` is missing.** This field tells the client how to parse the result object, so check which protocol version the server implements. A server on an earlier version does not include the field, and the client MUST then treat the missing value as `"complete"`. A server on 2026-07-28 MUST include it, so an omission there is a server defect. The same rules hold for `ReadResourceResult`, the result of `resources/read`.